An SMS code and a signing page are what a person uses to sign a document after Claude has sent out the request for a signature. The act of signing is left to that person, and Claude handles the sending of the request. This is how PaperOffice says e-signatures work in its document management plugin, which is listed in the Claude marketplace.